**Resuming a paused fallback response needs the full conversation**

After a refusal, a fallback model may answer and then pause before the turn ends. To continue on a thread-based conversation, the application supplies that paused response's token together with the entire conversation. The reason is storage: with server-side fallback and the Resumable Messages beta (`resumption-2026-10-08`) on the Claude API, responses produced by the fallback model are not saved to the message thread.